Each month, a finance analyst at a consulting firm runs a job that charges Claude spending back to departments by matching employee email addresses, then draws a chart of overall activity. After an upgrade to Claude API version `2026-10-21`, no rows match any employee and the chart is empty.

The job pulls from the Claude Enterprise Analytics API, where version `2026-10-21` changed two fields:

| Response | Gone | Use |
|---|---|---|
| Per-user usage and cost reports | `actor.email` | `actor.email_address` |
| Activity summaries | `summaries` | `data` |

The failed matching traces to the first row: both the usage report and the cost report now give the address as `actor.email_address`. The empty chart traces to the second, because the activity summaries response no longer has `summaries`. For requests sent with `anthropic-version: 2026-10-21`, the job should match employees on `actor.email_address` and build the chart from `data`.